A craft brewery's batch-log app records how warm each fermentation tank is and has Claude write tasting notes. Its Claude calls pass a few sampling settings, some inline and some from a config dict. The developer is preparing the move from the 0.x `anthropic` Python SDK to 1.x.

SDK 1.x removed the sampling parameters `temperature`, `top_p` and `top_k`. The search for them has to cover two spellings: keyword arguments such as `temperature=` and quoted dict keys such as `"top_p"`. A pattern that ends in `=` misses the dicts, so the bare names work better:

```bash
rg -n -F -e 'temperature' -e 'top_p' -e 'top_k'
```

Only hits that feed Anthropic SDK calls count. A dict key whose value ends up in an SDK call needs editing. The tank's `temperature` variable shares the name by coincidence and stays untouched.